**Zoom tool: geometry as well as small text**

A zoom tool, as built in the Claude Cookbook, crops a requested region from the full-resolution image and returns it magnified to Claude. Reading tiny labels is one use, and correcting geometry errors is another. Claude sees images in 28×28-pixel patches. In the recipe's chart, the Widget-A and Widget-E lines at month 48 are roughly 8 pixels apart, only a fraction of one patch. Which line is higher cannot be resolved at patch granularity, so the region must be magnified.